Tomás administers the proxy at a publishing house. Freelance editors from a partner agency work in the building under the agency's own Claude organization, and he wants the network to admit both companies' accounts and nobody else's. He is staring at an empty header field.

What he is configuring is Tenant Restrictions, Claude's network-level access control for Enterprise plans and Console organizations. The header name is `anthropic-allowed-org-ids`. Its value is a comma-delimited list of organization UUIDs, with no spaces between the values:

```
anthropic-allowed-org-ids: <org-uuid-1>,<org-uuid-2>,...
```

A single organization enters only its own UUID. With a partner involved, Tomás lists both, in this form:

```
anthropic-allowed-org-ids: 550e8400-e29b-41d4-a716-446655440000,6ba7b810-9dad-11d1-80b4-00c04fd430c8
```

Anthropic validates the header and blocks any organization that the list omits.